A graduate student wants Claude to work with the reading notes on her Mac, and she asks how it gets access and whether her computer will ask her first. According to the Claude marketplace listing for Read and Write Apple Notes, the extension uses macOS automation features and needs the user's explicit permission, given through macOS security prompts.

The wording has a quirk she should notice. The listing says: "It uses macOS automation features to interact with the Messages app and requires your explicit permission through macOS security prompts before accessing Messages or Contacts." So the apps it names as protected by the prompts are Messages and Contacts. The extension itself, however, is described as working with the macOS Notes app, where it creates, reads, updates and lists notes.